**Q: If I hook Slack up to the Claude app, it only looks at channel messages, doesn't it? Not DMs or files?**

A: It looks at more than channels. Anthropic's October 1, 2025 announcement says that when you connect Slack to Claude through the Slack connector, the link between a Slack workspace and the Claude apps, Claude searches your workspace's channels, direct messages and shared files. It searches them to find the context you need for better responses and research. Anthropic's examples include pulling relevant Slack discussions ahead of a meeting, gathering project updates from multiple channels, and finding action items buried in team conversations.